**Q: If Claude Code can't locate the old results when I relaunch a workflow, wouldn't it just quietly rerun everything from the top?**

It won't restart by itself. When Claude relaunches an earlier dynamic workflow run (a script that coordinates many subagents) and Claude Code can't find that run's saved results at all, the relaunch fails with this error:

```
nothing to resume
```

That behavior is the same in local sessions and in cloud sessions. To get going again, tell Claude to start the workflow over as a new run instead of relaunching the earlier one.